Dana handles tooling for a five-person design agency on a Claude Team plan. A developer there wants to run a weekend experiment through the API and asks her two things: how much the agency's credits are worth, and by what date they must be used. Dana had been guessing at both on a sticky note.

The Claude Console gives her both answers. Monthly API credits, offered for Max, Ultra, and Team plans, appear in the linked Console organization under **Settings > Billing**. Every credit in that list, the monthly API credits included, is shown with its amount and its expiry date. Dana can read the amount to size the experiment and the expiry date to schedule it in time. She can also tell the developer that this API usage is never charged to the agency's Claude plan.